Three developers share a Java repository for a restaurant-booking assistant. Each pastes a personal API key into a string constant, and each has to remember to blank it out before committing. Their workaround so far is a comment in capital letters above the constant.

The Anthropic Java SDK makes the constant unnecessary. `AnthropicOkHttpClient.fromEnv()` builds a client whose credentials come from the environment:

```java
import com.anthropic.client.okhttp.AnthropicOkHttpClient;

var client = AnthropicOkHttpClient.fromEnv();
```

It can use any of three things: the `ANTHROPIC_API_KEY` environment variable, the `ANTHROPIC_AUTH_TOKEN` environment variable, or a profile created by running `ant auth login` with the Anthropic CLI, `ant`. One teammate can export a key while another signs in through the CLI, and the shared code stays identical. For local development, including work on the beta Claude Managed Agents feature, this is the preferred approach over hardcoding a key.